**Just checking: the Affinity MCP server runs on my own machine, and I need both apps open for it to work. Right?**

Right on both counts. The Affinity MCP server, which connects Claude to the Affinity by Canva desktop app, runs locally on your device. Its Claude marketplace listing states that it is only active when both Claude desktop and Affinity are running, so with either one closed the server is not active. The listing sets one more condition: you need to stay up to date with the latest version of the Affinity desktop app. The server's configuration options are found inside Affinity, under Settings.